Aisha has a branch ready for the Anthropic TypeScript SDK and wants to know what to run before pushing, and how the automated checks will decide whether she has broken something for existing users.

In the anthropic-sdk-typescript repository the package manager is pnpm, and CLAUDE.md, the contributor guide, says to run the formatter before a push:

```sh
./scripts/format
```

For a quick check she can call `prettier`, `eslint`, `tsc`, `vitest`, and `pnpm` directly. The CI job named `detect-breaking-changes` checks out the generated tests from the base and runs `./scripts/lint` to see whether those tests still type-check against her branch. The guide warns that this job misses most breaks in hand-written API, along with all changed defaults and newly rejected inputs, so Aisha has to call those out herself.